An infrastructure engineer at a market research agency has a small server budget and dozens of Zoom interviews a week to turn into text and usage charts. He needs to know which approach is lighter to run.

The Zoom plugin's Meeting SDK Bot (Linux) guide compares resource usage for two bot types. A Meeting SDK bot, which joins as a visible participant, has higher usage because it runs the full SDK. Its listed use cases are interactive bots, recording and moderation.

An RTMS bot, an invisible read-only service, has lower usage because it is WebSocket only. The guide lists passive transcription and analytics as its use cases, which matches the agency's work. If the team later wanted the bot to moderate or record sessions, those jobs fall under the Meeting SDK bot and its higher resource usage.